Each matter in Anthropic's corporate-legal plugin (claude-for-legal repository) has one file recording its Parties, Matter type, Key facts in 2–5 sentences, Matter-specific overrides, Related matters and Notes on confidentiality. Above those sections sit the slug, the opened date in YYYY-MM-DD form, the status, and a confidentiality level of standard, heightened or clean-team. The very top line is a work-product header whose wording depends on the user's role; it is set per the plugin config's `## Outputs`, with `## Who's using this` in the practice-level CLAUDE.md as the reference. The matter-workspace skill defines this layout as the `matter.md` template.